A comment on an architecture map should carry the context of the component it concerns, so the saved object holds the node's id, its label and its file path (taken from the node's subtitle) alongside the typed text and a `Date.now()` id:

```javascript
state.comments.push({
  id: Date.now(),
  target: node.id,
  targetLabel: node.label,
  targetFile: node.subtitle,
  text: userInput
});
```

This shape, pushed onto `state.comments`, is the one given by the code map template in the playground skill of Anthropic's Playground plugin.